**File's uploaded, I have `file.ID`. How do I make it show up at `/data.csv` in a new Managed Agents session (Go)?**

Mount it through `Resources` when you create the session. That field of `anthropic.BetaSessionNewParams` is a slice of `anthropic.BetaSessionNewParamsResourceUnion`, and a file uses the `OfFile` variant with a `FileID` and a `MountPath`:

```go
session, err := client.Beta.Sessions.New(ctx, anthropic.BetaSessionNewParams{
    Agent: anthropic.BetaSessionNewParamsAgentUnion{
        OfString: anthropic.String(agent.ID),
    },
    EnvironmentID: environment.ID,
    Resources: []anthropic.BetaSessionNewParamsResourceUnion{{
        OfFile: &anthropic.BetaManagedAgentsFileResourceParams{
            FileID:    file.ID,
            MountPath: anthropic.String("/data.csv"),
        },
    }},
})
if err != nil {
    panic(err)
}
```

`FileID` is passed directly, while the path is wrapped in `anthropic.String`. The same Go SDK call names the existing agent and environment for the Claude Managed Agents session, and `file` is the result of `client.Beta.Files.Upload`.